**Reacting to mail from one sender in the email-agent demo**

To notify the user about a new email from a particular address, then star it and mark it read, the Claude Agent SDK email-agent demo puts the sender check at the top of an async TypeScript function:

```typescript
export async function handler(email: Email, context: ListenerContext): Promise<void> {
  if (!email.from.includes("example@email.com")) return;
  await context.notify("Notification message", { priority: "high" });
  await context.starEmail(email.messageId);
  await context.markAsRead(email.messageId);
}
```

Filtering belongs in this function. The same file imports its types and declares which event triggers it:

```typescript
import type { ListenerConfig, Email, ListenerContext } from "../types";

export const config: ListenerConfig = {
  id: "unique_id",
  name: "Listener Name",
  enabled: true,
  event: "email_received"
};
```

Together, the `config` and `handler` exports make up a listener file.